Metadata available, transcript withheld: that pattern appears for sessions run on users' machines when a Claude Enterprise organization's encryption key is unusable. Because the transcript content is encrypted with the customer-managed encryption key (CMEK), a request for it gets a 503 Service Unavailable response while the session stays listed. The data involved is local session transcripts, served by the Compliance API's messages endpoint.